Requests go uninspected for a period after a Claude Enterprise organization applies the unified HIPAA configuration from a chat-only starting point, and that period lasts until an Owner acts. Deciding in advance who acts immediately is part of preparing for the move. The setting that was switched off is inference hooks. Restoring it takes two steps in Organization settings, on the Data and privacy > Inference hooks page: turn on hooks, then Enforce verdicts.